**Q: If I delete a local Code session in Claude Desktop to tidy up my list, I can still pick up the conversation from the terminal later, right?**

Don't count on it. Claude Desktop v18.19841.1 (2026-12-01) changed what deleting a local session does, and afterwards you may not be able to resume its conversation in a terminal. That includes a conversation that you continued in the terminal, and one that you opened in the app by resuming or importing it. Keep the session if you still plan to resume it.

In the same release, Delete gained the ability to offer to delete the session's closed side chats as well.